**Q: Bucket first or workspace first? Legacy ZDR org, Claude Platform on AWS, setting up EFS.**

Bucket first. With a Legacy Zero Data Retention (ZDR) arrangement, Enterprise Frontier Safeguards (EFS, in beta) goes in this order:

1. Add the bucket and confirm that **Test setup** passes.
2. Read the instructions for turning on EFS for a workspace.
3. On the Workspaces page, create the workspace. Select the **Enterprise Frontier Safeguards** card, and pick your bucket under both storage settings.
4. If you want your own key, create and register it, then attach it on the workspace's Data retention page. Attaching it is permanent.
5. Check your setup.

Contact your Anthropic account team if the card or bucket isn't selectable, or if the Claude Console never finishes creating the workspace.